**`client.beta.skills.delete()` and `BetaContainerSkill`**

`client.beta.skills.delete()` deletes a Skill together with all of its versions in the Claude SDK releases where `client.beta.skills` stopped sending the `skills-2025-10-02` beta header. Those releases are Python SDK 1.2.0, TypeScript SDK 0.122.0, Go SDK 1.68.0, Java SDK 2.59.0, Ruby SDK 1.67.0, and C# SDK 12.44.0. The same change renames a beta Messages type: `BetaSkill`, the container Skill reference, is now `BetaContainerSkill`.